When a remote Model Context Protocol (MCP) server lists tools in a skill's frontmatter, it is asking for more access on the host machine, not describing its own environment. Hosts are therefore forbidden to let the frontmatter of an MCP-served skill broaden what tools or files the model can reach. The notable case is the Agent Skills field `allowed-tools`, which takes effect for such a skill only after the user explicitly approves that grant for that specific skill and is otherwise ignored. SEP-2640, the MCP Skills Extension created 2026-04-23 and now Final, names this rule "no implicit permission grants."